A seasonal cleanup tool at a ski resort operator removes Claude's access rules for winter-only vendor sites, but its log prints an empty value where the removed rule's ID belongs. The tool reads `id` from the response, as it does after adding a rule.

In the Claude Tag API, a beta for Claude Enterprise organizations only, these rules are a Bundle's domain entries. This request removes one:

```
DELETE https://api.anthropic.com/v1/organizations/claude_tag/bundles/{bundle_id}/domains/{domain_id}
```

The ID of the deleted entry comes back in a field called `bundle_domain_id`, and that is what the log should read. The spelling depends on the SDK language. Java uses `bundleDomainId`, PHP uses `bundleDomainID` with a capital `D` at the end, and both C# and Go use `BundleDomainID`. The call needs an Enterprise Admin API key and the Claude Tag API headers.